# Time-to-first-token and the Claude prompt cache

Time-to-first-token (TTFT) is the wait before a response begins. With prompt caching on the Claude Messages API, a request that finds its prefix in the cache resumes from it, and the improvement in TTFT is generally seen for long documents. A latency-sensitive application can meet a cache miss in two places: at the very first request, and after a pause that outlasts the cache entry. Each has its own remedy.

The first request is handled by pre-warming. Before a user triggers anything, the application sends a request with `max_tokens: 0` and a `cache_control` breakpoint on its system prompt or tool definitions. The API loads that prefix into the cache and returns at once with nothing generated: `content` is `[]`, `stop_reason` is `"max_tokens"`, and the fully populated `usage` block shows `output_tokens: 0`. This can reduce the cache-miss penalty on the user's opening message. The cost is an ordinary cache write if the prefix was not already cached, with zero output tokens billed.

Pauses are handled by the lifetime. A default entry lasts 5 minutes, while `"ttl": "1h"` inside `cache_control` extends it to an hour at additional cost. The longer lifetime fits latency-sensitive work whose follow-up prompts might come after more than 5 minutes. It likewise fits an agent waiting on a side-agent that runs past 5 minutes, and a long stored conversation whose user may take more than 5 minutes to reply.

The 1-hour option does not make a hit quicker. Both lifetimes behave the same with respect to latency, and they differ in how long the entry remains available and in cost. A pre-warmed entry is subject to its TTL too, so keeping a 5-minute entry warm takes a new pre-warm at least every 5 minutes.